Because Anthropic can change Claude's prices and plans at its discretion, a remembered price for the Claude Pro plan may be out of date or may belong to another region. The up-to-date regional price can be found in two places: the mobile app store, or the web address claude.ai/upgrade.